**`ca_certificate_pem` on `anthropic_beta_tunnel_certificate`**

`ca_certificate_pem` is a required String argument of the `anthropic_beta_tunnel_certificate` resource in the Anthropic Terraform provider. It holds a PEM-encoded X.509 CA certificate for the tunnel. The value must contain exactly one certificate, must include no private-key material, and has a maximum size of 8KB. If the argument changes to a different certificate, Terraform replaces the resource, meaning it is destroyed and re-created.

```terraform
ca_certificate_pem = var.tunnel_ca_pem
```